With streaming enabled, a Claude API response begins to arrive before the model has finished the full output. Users can watch the output appear in real time, which can significantly improve how responsive the application seems. The application can also process each part as it comes in, refreshing the user interface or carrying out other tasks in parallel. The benefit described is to perceived responsiveness.